**I use git worktrees heavily. When I list sessions for one checkout, sessions from my other worktrees show up too. Bug?**

No, that is the default behavior of `listSessions()` in the TypeScript Agent SDK. The function has an `includeWorktrees` option, a boolean whose default is `true`. When the directory you pass as `dir` sits inside a git repository, that default brings in sessions from all of the repository's worktree paths, not just the path you named.

If you don't want the other worktrees included, turn the option off:

```typescript
import { listSessions } from "@anthropic-ai/claude-agent-sdk";

const sessions = await listSessions({
  dir: "/path/to/project",
  includeWorktrees: false
});
```

The worktree behavior concerns the case where `dir` is inside a git repository.